**`user.interrupt`: who sends it, where, and why once may not do**

`user.interrupt` is an event that closes a session's open tool calls. After unpausing an agent on a self-hosted Claude Managed Agents server, an administrator sends it by itself to each of the agent's sessions that hasn't ended. Sessions of coordinators that use the agent and aren't paused belong on the list too. One interrupt may not finish the job, because the agent can respond by answering an earlier message and calling tools.